**Q: What's the process for getting from a stack of interviews to personas in Anthropic's product-management plugin?**

A: Its `synthesize-research` skill holds that personas should emerge from research data, not imagination, and it builds them in four steps.

1. Identify behavioral patterns, meaning clusters of similar behaviors, goals and contexts across participants.
2. Define distinguishing variables, the dimensions that separate one cluster from another, such as company size, technical skill, usage frequency or primary use case.
3. Create a persona profile for each behavioral cluster.
4. Validate with data by asking whether each persona segment can be sized using quantitative data.

Each profile in step three covers a name and brief description, key behaviors and goals, pain points and needs, context, and representative quotes.